The plugins dialog of the Claude Code VS Code extension does more than install plugins. From the same dialog, a user can configure a plugin, uninstall a plugin, and manage marketplaces. It opens when `/plugins` is typed in the prompt box at the bottom of the chat panel. The plugins it handles are additions that bring skills, hooks, and Model Context Protocol (MCP) servers to Claude Code.